**`thinking.display` values at a glance (Claude Fable 5.1)**

`thinking.display` decides whether the notes that Claude Fable 5.1 writes between tool calls reach a Claude API client. Those notes come back as progress-update `thinking` blocks.

| Value | Result |
|---|---|
| `"omitted"` (default) | The blocks are empty. |
| `"updates"` (beta) | The blocks contain the notes. Requires the `thinking-display-updates-2026-08-18` header. |
| `"summarized"` | The notes arrive along with summarized reasoning. |

With `"updates"`, render each non-empty `thinking` block as a status line.